**Recipe: Dockerfile lines for an Ubuntu sandbox image on a self-hosted Claude Managed Agents server**

These lines cover the shell settings and the two helper scripts that a custom sandbox image needs. Package installation isn't shown. The example assumes that the build context is the server's release archive and that this Ubuntu base keeps `d/dumb` under `/usr/share/terminfo`.

```dockerfile
ENV histchars=
RUN printf '\nset disable-completion on\n' >> /etc/inputrc
ENV INPUTRC=/etc/inputrc TERMINFO=/usr/share/terminfo HISTFILE=/dev/null
RUN test -r /usr/share/terminfo/d/dumb

COPY image-build/with-repositories.sh /usr/local/bin/cma-with-repositories
COPY image-build/with-egress.sh /usr/local/bin/cma-with-egress
RUN chmod +x /usr/local/bin/cma-with-repositories /usr/local/bin/cma-with-egress
```

**Placement.** The first four lines belong ahead of any `USER` line.

**Shell behavior.** The worker's `bash` tool has to run commands exactly as the agent wrote them. An empty `histchars` keeps `!` from acting as a history reference. The `inputrc` line turns off completion, which would otherwise consume tab characters. `HISTFILE=/dev/null` means that no history file is read or written.

**Terminal description.** `d/dumb` is the description that the worker's `bash` reads, and `TERMINFO` names the directory containing it. Look before you build: Debian and Ubuntu use either `/lib/terminfo` or `/usr/share/terminfo`, while Alpine with `bash` installed uses `/etc/terminfo`. The directory appears twice, so edit both places. A missing file makes the `RUN test` line stop the build.

**Scripts.** `cma-with-repositories` clones a session's repositories. `cma-with-egress` directs the session's tools to the egress gateway, if the server runs one. Both must be executable, and both go before the worker's command:

```bash
cma-with-egress cma-with-repositories ant beta:worker run ...
```

Leave the prefix off when the image runs the archive's `kubernetes/sandbox/worker.sh`, which starts the worker through both scripts.